A design team keeps its project brief in a Slack canvas. Noor, the project manager, asks the assistant to turn the brief into a task list and points it to that canvas, expecting it to open the content like any other Slack material.

Claude Tag, Claude working in a Slack workspace, cannot read a Slack canvas. It does read the messages in the thread where it is mentioned, and it reads attached files within size limits, including PDFs up to 5 MB and images up to about 3.75 MB.

So Noor gets the brief to Claude another way: she copies the canvas text into a message in the thread and asks for the list.

```text
@Claude turn the brief I pasted above into a task list with one line per deliverable.
```